**How a Google Cloud workload proves its identity to the Claude API**

Workload Identity Federation (WIF) lets a workload present a token signed by its own platform and trade it for Claude API access. On Google Cloud, that token comes from the instance metadata server. Every compute environment that can reach this server is able to ask for a Google-signed identity token representing its attached service account. The list covers Cloud Run, Cloud Functions, App Engine, Compute Engine (GCE), and Google Kubernetes Engine (GKE) with Workload Identity.

These tokens name `https://accounts.google.com` as their issuer. Anthropic checks them directly by means of standard OpenID Connect (OIDC) discovery, so validation calls for no additional configuration in Google Cloud.

The setup has three parts:

1. Register the Google issuer with Anthropic.
2. Bind a Google service account to an Anthropic service account.
3. Have the workload exchange its Google identity token for a short-lived Claude API access token.

Two kinds of service account appear in this list. The Google service account is the identity attached to the running workload, and it is the one the identity token describes. The Anthropic service account is created in the Anthropic organization and is the other end of the binding. There are also two tokens: the Google identity token goes into the exchange, and the Claude API access token comes out of it.

One group of users can skip all three parts. Teams on Claude Models on Google Cloud (Anthropic managed) authenticate with Google Cloud credentials and have no need for this federation setup.